The README for a crossword-clue generator contains the sentence "Each run is fire-and-forget, and nothing is kept afterward." Its author wrote that line from habit. The tool now hands a grid to an agent that rewrites clues until they pass a list of fairness rules.

That behavior comes from outcomes in Claude Managed Agents (beta, header `managed-agents-2026-04-01`), and the README sentence is wrong for it. A session, the resource in which the agent works toward the outcome, is stateful. Its transcript persists until the developer deletes it.

For zero data retention (ZDR), outcomes have the status "Not eligible". One exception exists: self-hosted Managed Agents under Legacy ZDR. An accurate README would say that session transcripts stay stored until deleted, and that ZDR eligibility covers only the self-hosted Legacy ZDR case.